Every Friday a nonprofit coordinator pastes the same long instructions into Claude to produce a volunteer newsletter. She would like those instructions packaged once, but she has never written a config file.

She can make her own Claude plugin, a unit that bundles skills, MCP connectors, commands and agents. On the plugins page at claude.ai/customize/plugins she selects **Add**, which offers two routes. **Create with Claude** starts a conversation in which Claude builds the plugin together with her, which suits someone who would rather describe the newsletter than write files. **Create a plugin** opens an editor where she writes the plugin's files directly.

A developer volunteering with her group has a third option: build the plugin as a folder for other people to install.